/org-voice-guide, the Claude for Nonprofits skill in Claude Cowork that builds a guide to an organization's writing voice, includes an approval step. Claude writes a short sample in the organization's voice and saves the guide once the user confirms that the sample sounds right. The user should read the sample out loud and, before approving, tell Claude which part sounds wrong and give feedback. Claude then offers to share the finished guide with the team and add it to the map of where records are kept, so the other skills can use that voice in future drafts.